A developer at a farm equipment rental marketplace is building a small command-line tool in Python with two commands: `show` prints the GitHub code that Claude can use from Slack, and `set` changes it.

Each command maps to one Python SDK method of the Claude Tag API, a beta for Claude Enterprise organizations only. Both methods act on a Claude Tag Bundle, which grants Claude repository access wherever it is attached in Slack, and both take the Bundle's `capp_` ID first.

```python
import anthropic

client = anthropic.Anthropic()

result = client.beta.organization.claude_tag.bundles.repositories.retrieve(
    "capp_011CZkZjLP1cWxj5EtMmdgbq"
)

result = client.beta.organization.claude_tag.bundles.repositories.update(
    "capp_011CZkZjLP1cWxj5EtMmdgbq",
    repositories=["acme-labs/*", "acme/web"],
    read_only_repositories=["acme/api", "acme/docs"],
)
```

`retrieve` returns the write access list and the read-only list in one request. `update` replaces whichever lists the tool passes and keeps a list that it omits. Any repository left out of a passed list is removed.